**Scheduling with customers before rebuilding an app's billing**

Once the account that bills a product's linked customers is archived, the developer can't finish the repair alone. Every customer must link again through someone who holds their Admin or Billing role, which makes settling on a time the opening move. Next, existing links are removed one customer at a time. Calling the unlink endpoint won't work for this, because it depends on the archived operator service account. The tool for the job in Linked billing, a beta feature for the Claude API, is the Claude Console.